**Finding a session's last response and last touch**

To learn what a Claude Code session said most recently and when they last touched it, a user working in the command-line interface can read both from a session list. Every row there shows the session together with its last response and the time of the user's last touch. The list belongs to agent view, which Anthropic announced on May 11, 2026, as a research preview.